A developer building a cost dashboard for an internal coding assistant wants to see how much was discounted when a refused request was retried on a second Claude model. He has been estimating the savings by hand from monthly totals.

The discount comes from fallback credit, a Claude Platform beta (header `fallback-credit-2026-07-01`) that avoids paying twice to cache a conversation after a refusal. It appears in the retry response's `usage` object as tokens moved between two fields. `cache_creation_input_tokens`, the count billed as cache writes, is lower. `cache_read_input_tokens`, the count billed as cache reads, is higher by the same amount.

If 40,000 tokens are credited, for instance, the creation field drops by 40,000 and the read field rises by 40,000, leaving their sum unchanged. His dashboard should record both fields for every retry so that its cost figures reflect the credited bill.